**Telling the loop which files define the eval**

An eval of a Claude app is carried out by code: a script that runs the cases, a grader that scores them, and whatever other files the eval command executes. For an unreviewed edit to one of those files to be noticed, the loop needs a written record of which files they are. The user supplies the names, given as repo-relative paths. In the `/claude-api hillclimb` workflow, which iterates on an app against a fixed eval, that record is stored in `_state.json.harness_paths`.